# Troubleshooting: the runner token check fails

**Applies to:** Claude Code self-hosted runners pointed at a self-hosted Agent Proxy (public beta), other than runners that register directly. The token check confirms that a runner registers through the proxy, and it comes before the test that stops the proxy.

**What a healthy runner shows**

The first signal is in the runner's `/healthz` response, which you request from your own shell. Its `last_poll_at` value shows a time. If the runner started with direct API access closed, a time there is evidence that it polls through the proxy. For an on-demand runner, make the request while its session runs.

The second signal comes from inside a session that has no repository:

```bash
claude self-hosted-runner decode-token
```

The expected answer is `this is a proxy session token`.

**Symptoms of failure**

- `last_poll_at` shows no time.
- `decode-token` prints claims.
- The runner keeps logging `Poll failed` with a connection error that doesn't name the proxy. This counts as a failed check on its own.

**Fix**

1. Update every copy of the proxy.
2. Check that no device removes headers or query parameters.
3. Replace the runner.

Contact your Anthropic account team if the check still fails after those three steps.